**My team just started running agents on Claude Managed Agents, and honestly they feel like black boxes. What are our options for seeing what goes on inside a session?**

Claude Managed Agents (beta) gives you three, and each answers a different question. To learn what the agent did, open the session viewer in the Claude Console, which needs no code at all. To learn what the work consumed, read the session's `usage` totals, named `Usage` in the C# and Go SDKs. And if your team already watches its systems in an observability platform, set up OpenTelemetry tracing, which brings the session's turns, model requests and tool uses into that platform.